A streaming music company has removed one cluster's copy of the stack connecting Claude to its catalog tool and deleted the Secrets. A failed setup pod is still listed, and one object refuses to disappear.

After deleting the Secrets of a Helm install of a Claude Enterprise MCP tunnel, check what is left:

```bash
kubectl -n mcp-tunnel get pods,secrets
```

The list should show nothing from this install, apart from any renewal pods that stay on Argo CD. If a failed setup Job or its pods remain, remove the Job and its objects:

```bash
kubectl delete job,sa,role,rolebinding,netpol -n mcp-tunnel \
  --field-selector metadata.name=mcp-tunnel-setup
```

With Argo CD, an object that stays needs its `argocd.argoproj.io/hook-finalizer` finalizer removed, for example with `kubectl edit`. An install with another name uses that name in place of `mcp-tunnel` in these commands.